A backend contractor for a podcast studio builds a signed token, places it in the request header, and gets back a vague exception from Zoom's authorization service. The text doesn't say what broke, only a code: 4724.

The OAuth error reference in the Zoom plugin, the partner-built Claude plugin in the anthropics/knowledge-work-plugins GitHub repository, lists 4724 with the message "Exception error message." Its described cause is specific: an invalid JWT token was passed in the header. A JWT, or JSON Web Token, is a signed token format.

The recommended mitigation has two checks. The contractor should verify that the JWT token is correctly signed, and also verify that the token actually passed in the header is valid. Both checks concern the token her own code sends.